**Going beyond the sample design prompt**

After trying Anthropic's `<frontend_aesthetics>` system prompt snippet, which encourages Claude to produce more distinctive front ends, a developer may want the complete skill definition to consult as well. Anthropic makes it public at this address:

```text
https://github.com/anthropics/claude-code/blob/main/plugins/frontend-design/skills/frontend-design/SKILL.md
```

That link opens the `SKILL.md` file of the frontend-design skill, kept under `plugins/frontend-design/skills/frontend-design/` in the `anthropics/claude-code` GitHub repository.